**Q: I recall legal aid letters usually aiming for about a 6th-grade reading level. Is that the figure Anthropic's legal-clinic plugin gives supervisors?**

A: Yes. According to the build-guide skill in that plugin, which is part of the claude-for-legal GitHub repository, 6th grade is the usual target for client communications in legal aid. The figure appears in the checklist that `/legal-clinic:build-guide` offers a supervising attorney who is writing a practice-area guide. It comes attached to a question for the supervisor to answer: "What's the reading level for client communications?"